**Q: Claude gave me a helpline number and I've been staring at it for ages. I'm worried I'll freeze up, or they'll make me explain everything. Is it weird to be this nervous?**

Not at all, since feeling nervous about contacting a crisis helpline is common. Helplines understand this and won't push you to share more than you're ready to. You control the pace and depth of the conversation from start to finish.

You don't need a script or any special preparation. If it helps, open with something simple, such as "I'm feeling nervous about this call." The responder will ask some questions to understand your situation, and you decide how much to say in reply. Many helplines also offer text or online chat if speaking aloud feels too hard.